A task such as writing a script to a file and then running it from a shell calls for both file editing and command execution. In the Claude API, a single declaration covers both needs: adding `{"type": "code_execution_20260120", "name": "code_execution"}` to `tools` enables the sandboxed code execution tool, with no separate entry for each ability. Claude then works on files (creating, viewing, editing) through `text_editor_code_execution` and issues shell commands through `bash_code_execution`.